`ApiKey`, `AwsClient` and `UserId` show how the Anthropic SDK for Rust expects initialisms to look in PascalCase and camelCase: cased like ordinary words. `GitLab` shows the companion case, a product name that is not an initialism and so retains its capitals. Reviewers apply this to newly added public names, parameters and options written by hand, with two exemptions: one that overrides or implements an existing name, and one that is the same option on another client. Miscasing counts as an "Important" finding under REVIEW.md in the anthropic-sdk-rust repository.